Chat, Voice, Web search and Research are core chat features of Claude Enterprise, and each is eligible under Anthropic's Business Associate Agreement (BAA). File creation and code execution is eligible as well, except for network access and external sites. Coverage depends on the organization's Primary Owner activating HIPAA compliance under "Data and privacy" in organization settings and accepting the BAA, since standard Claude Enterprise plans do not include it without that action.